**Matching your situation to a Google credential method**

What an organization already has decides how Claude Desktop on 3P (third-party inference) authenticates to Claude Models on Google Cloud (Anthropic managed). If in-house tooling already obtains Google access tokens, use a helper script. If a Google credentials file gets distributed to devices, use the credentials file method. Users with both the gcloud CLI and their own Google accounts can use gcloud sign-in. Where users have their own Google accounts and the administrator wants neither to install tools nor to hand out a file, the fit is in-app Google sign-in.